**My instinct is to add a "check_inbox" tool that agents call every few turns. Is that how the Claude Cookbook's async multi-agent orchestration recipe delivers messages?**

No, agents in that recipe never poll. Delivery is inline: after the Python agent loop runs a turn's tool calls, it drains (empties) the agent's inbox on the shared message hub and attaches the formatted messages to the last tool result.

```python
inbox = hub.drain(name)
if results:
    results[-1]["content"] += hub.render(inbox)  # ← the key line
messages.append({"role": "user", "content": results})
```

Here `results` is the list of `tool_result` blocks for the turn, and `hub.render` turns the messages into text. Whatever tool the agent just called, waiting messages come back with its output, so an inbox-checking tool is unnecessary.